How fast someone likes to move, how many people are coming and how much they plan to spend all affect what fits into a day of travel. Broad interest categories, meanwhile, say little about what a person wants to see. For these reasons, a prompt asking Claude for an itinerary should spell out pace, group size and budget, together with the destination, the number of days, and the exact experiences, neighborhoods or styles the traveler cares about.